**How srt resolves a literal-marked path**

A literal-marked entry in Anthropic Sandbox Runtime (srt) is an object with a `path` and `"literal": true`, used to name a path that is never a pattern. It resolves `~` and relative paths just as a string entry does. Symbolic links are followed as they are for any path without glob characters, and a marked allow has no check for them. A `/**` at the end is part of the name rather than a wildcard.

```json
{ "path": "/work/*.env", "literal": true }
```